**Artifact URL or `/artifacts`: updating from another session**

A Claude Code artifact, the interactive page that a session publishes to claude.ai, can be updated from a session other than the one that created it. There are two ways to point Claude at the page. You can give Claude the artifact's URL, or you can attach the artifact with the `/artifacts` command. Artifacts are available on Pro, Max, Ultra, Team, and Enterprise plans. A prompt that uses the URL looks like this:

```text
Update https://claude.ai/code/artifact/5fbea6f3-... with today's numbers.
```